### Where do `apikey_...` and `wrkspc_...` values come from?

*Newbie here. Examples for the Claude usage report filter on IDs with those prefixes, but I only know our workspaces by name. How do I find the IDs?*

You look them up separately and then plug them into the report. For API keys, the List API Keys endpoint returns your organization's API key IDs. For workspaces you have two options: call the List Workspaces endpoint, or find the workspace IDs in the Claude Console.

With the IDs in hand, pass them to `/v1/organizations/usage_report/messages`, the usage endpoint of the legacy Usage and Cost API, through the `api_key_ids[]` and `workspace_ids[]` query parameters. That endpoint is supported for Claude Console organizations and requires Admin API credentials.